**How LG CNS's Build Center Runs a Claude Code Modernization Project**

The Build Center is LG CNS's 200-engineer technology delivery organization. These steps describe a typical project there.

1. **Form a pod.** A project runs in pods of five to seven people, made up of a Solution Owner, Architect, Engineers and DevOps.
2. **Plan with Claude.** The team presents the project's objective and intent to Claude and asks it to propose an approach.
3. **Decompose the work.** Once the direction is set, the work is split into small, clearly scoped tasks defined in YAML. Senior engineers now center their role on this kind of direction setting: defining the tasks a large-scale project requires, cutting them along the right boundaries, and fixing the work sequence and the chaining strategy between them.
4. **Chain context through files.** Each stage stores its output as files on the local file system, and those files are passed to the next stage.
5. **Run the stages through the harness.** The harness is an engineering orchestration layer that the Build Center built around Claude Code. It links legacy analysis, business logic extraction, code generation, testing, verification and quality management. It exists because enterprise customers expect security, compliance, testing and uniform quality across thousands of APIs and screens, which generated code alone does not supply.
6. **Keep the harness thin.** LG CNS uses lightweight layers for validation, context scoping and quality checks. Hyosup Bae, who heads the Build Center, advised: "Trust the model. Building an overly thick harness to prevent every possible failure constrains the model's performance and increases token consumption."